**Q: My apiKeyHelper script prints a short login banner before the key. I thought Claude Code just trimmed the output and sent it along?**

That was the behavior before v2.1.227, when Claude Code stripped surrounding whitespace and sent whatever the command printed. From v2.1.227 on, it doesn't. If the command in your `apiKeyHelper` setting outputs anything besides the key, such as a banner or a log line, you get the "Your apiKeyHelper script is failing" error. The terminal panel reads `returned output that cannot be used as an API key` and explains what's wrong, but it doesn't echo the output back. Change the script so the key is the only thing written to stdout.